**Q: I keep seeing "adaptive reasoning" mentioned for Claude Code. What is it, and what do I adjust if I want more or less thinking?**

Extended thinking is the reasoning Claude emits before it responds. Adaptive reasoning makes that thinking optional on each step, which lets Claude answer routine prompts faster and save deeper thinking for the steps that benefit from it. Fable models, Sonnet 5 and later, Haiku 5.5, and Opus 4.7 and later always use it.

On models that support adaptive reasoning, the effort level is the primary control over how much thinking happens. Change it with `/effort`, for example `/effort high`. The separate thinking settings turn thinking on or off and decide how it displays. You can also ask for more or less thinking in your prompt or `CLAUDE.md` file.